Basic Building Blocks is one of two categories of agent workflows in the Building Effective Agents Cookbook, which is part of the `anthropics/claude-cookbooks` GitHub repository. The category has three members, listed in this order: Prompt Chaining, Routing and Multi-LLM Parallelization. The cookbook's other category is named Advanced Workflows.